Devon copies a model's threat analysis out of a terminal and pastes it into his repository by hand after every review. The Claude Cookbook's vulnerability detection agent (April 22, 2026) avoids this with a two-turn `ClaudeSDKClient` session in the Python Claude Agent SDK and the built-in Write tool.

```python
from claude_agent_sdk import ClaudeAgentOptions

tm_options = ClaudeAgentOptions(
    model="claude-opus-4-7",
    cwd=str(TARGET_DIR),  # directory holding the code
    allowed_tools=["Read", "Write", "Edit"],
    disallowed_tools=["Bash"],
    permission_mode="acceptEdits",
)
```

The recipe also passes a `system_prompt` recording the authorized scope. Its bootstrap prompt says "Do not write any files yet", and in the sample run that turn only read `canary.c` and printed a draft. The interview prompt supplies the owner's answers and asks for the refined model in `THREAT_MODEL.md`; the agent saved it to the target directory with Write. The notebook raises a `RuntimeError` if the file is missing afterward.